Runners ask an earbud coach "should I slow down?" mid-stride. The developer's timings of the Claude API calls show two complaints: a gap before the first word, and, on training-plan questions, output that is mostly thinking.

Reducing thinking addresses both waits. For silence before the first visible output, the lever is no thinking up front. It sits beside streaming and a spoken holding phrase, which change how long the wait feels more than how long it is. For output dominated by thinking, lower effort is the usual lever, and turning thinking off altogether is the steepest trade. Both give up capability directly in exchange for time. Before keeping either for training plans, the developer confirms on the eval that quality held and checks the typical wait as well as the slow tail.